**Just pick the highest number in Claude's language benchmark?**

*For Swahili on Global-MMLU I see 99.2% for Claude Fable 5.2, 98.4% for Claude Opus 5.6, 97.7% for Claude Sonnet 5.6 and 94.0% for Claude Haiku 5.5. Highest wins, right?*

Those figures can't rank models. Global-MMLU extends the MMLU test set to 42 languages, and each score is a percentage of the same model's English score, measured zero-shot with adaptive thinking at `max` effort. They're meant for comparing languages within one model, and gaps under about 1 percentage point are measurement noise.

To choose a model, compare the tiers and balance multilingual quality against cost and latency. Multilingual support is available on every Claude model, so all tiers are candidates. Measure each candidate's output quality in Swahili with your own evaluations.